# A Skeptic's Objections to Anthropic's Claude Benchmark Results, With Replies

**"An agent could compare the code against a clean installed copy."** Anthropic's internal defect-search benchmark on Claude Managed Agents draws on public Python packages, so the concern is reasonable. The evaluation removed installed copies of those packages from the machine before any agent started. It also confirmed that no connection from the machine succeeded. Agents had only the benchmark's own shell and file tools, inside that isolated virtual machine.

**"The score reflects a judge's taste."** Grading on this benchmark is deterministic. The corpus, about 22 million tokens from 14 packages and too large for one context window, contains 130 planted defects for a configuration to find.

**"One lucky run decides the ranking."** Each configuration ran ten times, 170 runs in all, from October 27 to November 4, 2026. One caveat stands: the 50 runs involving Claude Fable 5.2 predate that model's release.

**"Small differences at the top are overread."** This objection has support. Among configurations without Claude Fable 5.2 that exceeded a mean F1 of 0.80, the score ranges overlapped in every pair. Prices did not cluster the same way: Claude Opus 5.5 with Claude Sonnet 5.5 subagents averaged $139 USD per run, and Claude Fable 5.1 alone at `high` effort averaged $716.

**"A positive number for an advisor proves that advice helps."** It does not. An advisor is a second model that the working model, the executor, may consult. In Anthropic's GPQA Diamond runs of October 7, 2026 (two per configuration), Claude Haiku 5.5 scored 0.5 points higher with a Claude Opus 5.5 advisor attached, and Claude Sonnet 5.5 scored 1.0 higher. Both gains were within run-to-run noise. The tool was added with no prompt asking for consultations, and neither executor called it once.